# Troubleshooting: `@claude review` produced no review

**Symptom.** A pull request shows no **Claude Code Review** check run, which means that Code Review, Claude Code's pull request reviewer, never started on it. You commented `@claude review`, which is the correct first step, and nothing seems to have followed.

**Confirm the symptom.** A 👀 reaction on your comment is not confirmation that a review is coming. The evidence is a check run titled **Code review queued...** or **Code review in progress...**. If neither shows up, go through these causes.

1. **The command is in the wrong place.** An inline comment, a review body and an edit to an existing comment all fail to start a review. Write a new top-level comment on the pull request and put `@claude review` at the very start.
2. **Your permission is too low.** The commenter needs write, maintain, or admin permission on the repository. When the pull request comes from a fork, the base repository's permission is the one that counts. If the pull request isn't yours, Claude can answer: "No review was started: manual reviews can only be requested by someone with write access to this repository." Ask a person with write access to post the comment.
3. **Code Review isn't on for this repository.** An Owner or a Claude Ship admin has to add the repository. One exception applies: where a Claude Approvals policy reads Claude's review, a new comment whose only content is `@claude review` can still start a review.
4. **The budget ran out.** In this case Claude posts a comment that begins with "⚠️ Code review skipped".